**When Claude Code 2.1.349 asks, and when it doesn't: a comparison**

Version 2.1.349 of Claude Code changed several prompts. Some moved to a later moment, some are new, and one went away in certain permission modes (the modes, such as auto and bypass, that govern when Claude asks before acting).

| Situation | Condition | Behavior in 2.1.349 |
|---|---|---|
| A sandboxed command targets a site | You haven't allowed the site | The command fails at once, and a card asks after the turn |
| Auto mode blocked a command in a subagent | Connected to Anthropic directly | You are asked once the subagent has finished |
| A tool call needs authentication | An MCP server or claude.ai connector asks for it | A sign-in prompt appears |
| Claude runs `git status`, `diff` or `log` | You trust only a folder inside the repository | Claude asks first, except in auto mode |
| Claude in Chrome takes a browser action in VS Code | It is enabled by default | It follows the session's permission mode, so auto and bypass mode no longer ask |

The network card has two keys. `Ctrl+X O` allows the site for the current session, `Ctrl+X Y` allows it always, and Claude retries afterward.

The git question goes away if you trust the repository's top folder, or use `--add-dir ~` when the repository is your home folder. Windows has a related rule: auto mode assumes you have uncommitted work when `git` comes from Cygwin or MSYS2. Putting Git for Windows first on `PATH` lets it check.